Four of the five original commands in Claude's text editor tool survived the release made for Claude 4. On April 29, 2025, `text_editor_20250429` kept `view`, `create`, `str_replace` and `insert`, which preserved the tool's ability to view, create and edit files. The fifth command from the October 22, 2024 version was taken out in that release, and its name was `undo_edit`.